Before declaring its class for managing Canvas API video, the Zoom plugin's Windows example for the Zoom Video SDK (`video-rendering.md` in `anthropics/knowledge-work-plugins`) sets up its includes and a namespace macro. One include is the Windows header, another is the SDK's interface header, and the macro stands on a line of its own:

```cpp
#include <windows.h>
#include "zoom_video_sdk_interface.h"

USING_ZOOM_VIDEO_SDK_NAMESPACE
```

These lines sit near the top of the header file named `VideoCanvasManager.h`.